Oleg does embedded work on a lab computer whose home directory has very little space. He would prefer Claude Code's files to live on a larger drive, and he has been moving old files out of his home folder by hand.

Claude Code has a direct way to relocate them: set `CLAUDE_CONFIG_DIR`. Normally the home-directory files live in `~/.claude`, the `.claude` folder in the home directory (`%USERPROFILE%\.claude` on Windows). With `CLAUDE_CONFIG_DIR` set to another location, Claude Code stores three things there instead: settings, session history and plugins.

Oleg points `CLAUDE_CONFIG_DIR` at a folder on the larger drive. It concerns the home-directory files. A project's `.claude` folder, which holds `.claude/settings.json` and `.claude/settings.local.json`, is a separate folder inside the project.